A law firm that bills by client-matter number, or a contractor that tracks effort by charge code or work breakdown structure (WBS) code, can see most of its Claude spend broken out by those same codes. On Claude Enterprise plans, the feature for this is project tags. The codes are attached to a project, whose tags then cover the work done in it, or directly to a chat or session when the work happens outside a project. The resulting spend by tag is available in organization settings and through a beta API.